**Patient stratification with the Owkin connector**

The Owkin connector in Claude, for Research Use Only, can refine patient stratification with Owkin's Pathology Explorer agent. It profiles 6 distinct cell types in granular detail, including understudied populations like neutrophils and eosinophils. Spatial organization analysis characterizes tumor micro-environment structures and phenotypes beyond simple counts. An example prompt is: "I'm looking for Lung Adenocarcinoma patients that might be resistant to immunotherapy. Are there cases with low immune infiltration in the TCGA cohort?"